**Biggest batch of members per request?**

*Our Claude Enterprise org has several thousand people. Largest page the Admin API will give me?*

The ceiling is 1,000 per request. On member and invite lists, `limit` accepts up to 1,000 and falls back to 20 when you omit it, so an organization of your size takes several requests.

Every response has a `data` array with the records, plus three paging fields:

```json
{
  "has_more": false,
  "first_id": "user_01AbCdEfGhIjKlMnOpQrSt",
  "last_id": "user_01AbCdEfGhIjKlMnOpQrSt"
}
```

Use `first_id` and `last_id` to fill in `before_id` or `after_id` on the next request. Send no more than one of those two parameters at a time. Keep requesting pages until `has_more` comes back as `false`.